`client.Beta.Sessions.Events.StreamEvents` and `client.Beta.Sessions.Events.ListAutoPaging` work together in the Go SDK when a client reconnects to a Claude Managed Agents session that is already under way. The order has three steps. `StreamEvents` is called first, so the event stream is open and buffering. `ListAutoPaging` comes next and lists the session's past events, whose IDs the client collects. Last, the client tails the live stream and skips every event whose ID it has already collected.